Google Cloud users have two offerings of Claude models, one Anthropic managed and one Google managed. On the Amazon side there are three: Amazon Bedrock, Amazon Bedrock (bedrock-runtime) and Claude Platform on AWS. Microsoft Foundry and the Claude API bring the count to seven. On all of them, direct prompting of Claude through the Messages API has stable status.